Granting the Google Cloud IAM role `roles/claude.viewer` on Claude Models on Google Cloud (Anthropic managed) exposes every session's complete event history to the grantee. One permission is behind all session-level reads: fetching events at `GET /v1/sessions/{session_id}/events`, streaming them at `GET /v1/sessions/{session_id}/events/stream`, viewing resources, and reading threads with their events and streams share the same check as reading the session. That permission is `sessions.get`, and the viewer role includes it.